**Moving Claude beyond a throwaway browser**

To let Claude work in a browser that matters, restrict destinations at three levels: a URL policy that rejects unneeded `navigate` URLs, request interception in your driver applying identical rules, and container egress policy for traffic the driver never sees. Next, limit file movement by confining downloads and uploads, or by keeping uploads disabled. Put consequential actions behind the `confirm` approval callable. Finally, give each session its own dedicated VM or container for the browser host. Together these make up the six safety steps for the beta browser toolset in Anthropic's Python and TypeScript SDKs.